**A prompt word limit for the advisor is a soft constraint**

The advisor tool (`advisor_20260301`, beta on the Claude Messages API) has an executor model consult an advisor model, and you can ask the advisor for a word limit in the user message. That limit is a soft constraint, which means the advisor can exceed it. Ask for roughly 80 percent of your true ceiling. If your real maximum is 100 words, this line leaves the right margin:

```text
(Advisor: please keep your guidance under 80 words. I need a focused starting point, not a comprehensive plan.)
```